**Q: Our Zoom Web Client View app mostly works, but state gets messy when people drop and come back or sit in the waiting room. What does the Zoom plugin recommend for handling events?**

The Meeting SDK Web Client View 5-Minute Preflight Runbook, part of the Zoom plugin in Anthropic's knowledge-work-plugins repository, gives three checks for event and state handling. Correlate meeting and session state changes with the participant's identity and role. Handle reconnect and waiting-room transitions explicitly, which covers the two cases you describe. Finally, keep callback, promise and event handlers idempotent, meaning that running a handler twice has the same effect as running it once. The runbook's stated reason for that last point is to avoid duplicate actions.